Whenever something breaks, the inventory tool that Noor wrote returns the single word "failed". Her agent then guesses at several more inputs before it recovers or gives up.

The Claude Cookbook "Tool evaluation" recipe (September 2025, Python, model set to `claude-sonnet-4-6`) asks agents to comment on errors met during tool use, and its sample report contained a recommendation that fits her case. After the mortgage task, the Feedback asked for better error messages that explain why an operation failed and suggest alternatives. The pH task's Feedback likewise said that the `calculator` tool's messages indicated missing functions without offering alternatives or guidance on supported syntax. Opinion was not uniform, since the quadratic task's agent found the messages helpful for identifying syntax issues.

Noor can rewrite each failure message to state the cause and name an input or method that works.